**Q: I'm just getting started with the Zoom plugin for Claude. Is there somewhere in it that tells me which Zoom permission goes with which API?**

Yes. The partner-built Zoom plugin for Claude, kept in the GitHub repository anthropics/knowledge-work-plugins, ships a reference file inside its oauth skill at `skills/oauth/references/classic-scopes.md`. The file lists Zoom's classic OAuth scopes, which are the named permissions an app requests, such as `contact:read` or `dashboard:read:admin`. Each scope comes with a short description and a list of its associated APIs, grouped under product headings like Contacts, Dashboard and Device. The file credits Zoom's own documentation as its origin: https://developers.zoom.us/docs/integrations/oauth-scopes/. From the repository root, the full path is `partner-built/zoom-plugin/skills/oauth/references/classic-scopes.md`.